Support staff at a furniture retailer struggle to tell agent sessions apart by IDs like `sesn_011CZkZAtmR3yMPDzynEDxu7`, so their developer, Luca, keeps a spreadsheet that maps IDs to order numbers. The company runs agents on more than one cloud, and he assumes each would need its own payload to store a label.

Managed Agents Update Session (beta, `POST /v1/sessions/{session_id}`) can set that label on the session itself through `title`, the human-readable session title, which takes 1 to 500 characters. The example request body is identical at `api.anthropic.com`, on Claude Platform on AWS and on Google Cloud (Anthropic managed):

```json
{"title": "Order #1234 inquiry"}
```

Luca can build this JSON once and pass it with curl's `-d` option on any of the three. The URL, the authentication and the way the workspace is specified are the parts that change by platform.